**Q: I expected all instructions to live in the `system` parameter, but `TASK_SPECIFIC_INSTRUCTIONS` isn't there in Anthropic's Python customer support example. How does Claude receive it?**

It arrives as the opening of the conversation. The `ChatBot` class passes `system=IDENTITY` to the Claude API, while the Streamlit app seeds the message history with the task instructions, imported from `config`:

```python
from config import TASK_SPECIFIC_INSTRUCTIONS

if "messages" not in st.session_state:
    st.session_state.messages = [
        {"role": "user", "content": TASK_SPECIFIC_INSTRUCTIONS},
        {"role": "assistant", "content": "Understood"},
    ]

chatbot = ChatBot(st.session_state)
```

The instructions are the first `user` message, followed by an `assistant` message reading `"Understood"`. The `if` check stores this pair only when the session state has no `messages` yet. `ChatBot(st.session_state)` then hands the session state to the bot, which appends to that list and sends it to Claude.